**During a traffic spike our Claude API trace export logged 429s and 503s, and last week there was a 413. Same underlying problem?**

Probably not. For OpenTelemetry deliveries from the Claude API, status 408, 429 or any 5xx likely means that your endpoint was overloaded, limited the request rate, or had an error of its own. The API retries these later, a limited number of times.

The 413 belongs to another group. A 4xx status other than 401, 403, 404, 408 or 429 likely means that the endpoint refused the request, for example over its size or format. These aren't retried later. One special case exists: after a `400`, `406`, `415` or `422` reply to a gzip-compressed request, the API immediately resends the same spans uncompressed.